The footer line on the slide generated by the S&P Global funding-digest skill is set in small medium-gray text. It follows the template "Deal Flow Digest · [Period] · Sources: S&P Global Capital IQ · Generated [Date]". The two bracketed placeholders stand for the period that the funding recap covers and the date on which the slide was generated. The skill is part of the S&P Global partner-built plugin in the anthropics/financial-services repository.